A conference organiser's agenda builder saved a three-day programme that held only a day and a half of sessions. The JSON had parsed cleanly, so the developer had taken it as complete.

The `save_agenda` tool uses `eager_input_streaming: true`, which makes the Claude API stream input fragments without buffering or validating them. Any stop other than a tool call can cut a `tool_use` block off mid-input, and a truncated input usually parses as a valid partial object. A successful parse therefore proves nothing about completeness. The check that catches the cut is the response's `stop_reason`:

```python
message = stream.get_final_message()
if message.stop_reason == "tool_use":
    validate_and_run(message)   # the app's own function
```

`"tool_use"` is the only value on which tools run. If the agenda was cut by `max_tokens`, the right move is to skip the tool and retry with a higher `max_tokens`.